**Q: Defining a table for Claude's thinking-block reports. Which fields does each entry have, and is it one row per request?**

Plan on one row per thinking block. When a Messages API request to a model such as Claude Fable 5.2 carries the beta header `thinking-binding-controls-2026-08-01`, the response's `input_transformations` array describes each dropped or failed block with three fields, `type`, `path` and `reason`:

```json
{"type": "thinking_dropped", "path": "messages.7.content.0", "reason": "prefix_binding_mismatch"}
```

Here `type` says the block was removed, and `reason` says the history before it changed. The `path` indexes the `messages` array exactly as your client sent it, so this one is `messages[7].content[0]` in your own request body. Store the request body alongside the row so the path stays resolvable, and let the columns accept new values, because later checks add them.